Which arguments should be mandatory? An engineer at a greenhouse automation company faces that question while wrapping assistant start-up in an internal function for colleagues who analyze irrigation logs. His draft signature demands a name, attachments and tags from every caller.

The assistant runs on Claude Managed Agents, and creating a session there has just two required fields. One is `agent`, a reference to an agent created beforehand. The other is `environment_id`, the ID string of the environment, which is the template for provisioning the container. The smallest TypeScript call is:

```ts
const session = await client.beta.sessions.create({
  agent: agent.id,
  environment_id: environmentId,
});
```

His wrapper can treat `title`, `resources`, `initial_events`, `vault_ids`, `budget`, `async_tools` and `metadata` as optional. A session created without `initial_events` is registered in `idle` and starts no work until it is sent input.